An event planner had used the same project tool for years, with all her boards in one account. When she went to connect it to Claude, she asked whether using her Claude login meant starting over as a new customer.

Sign in with Claude covers her case as well as new sign-ups. In the beta that Anthropic announced on December 16, 2026, users who already have an account with a plugin can link to that account with their Claude account. A plugin is the connection between Claude and an app or tool, and linking applies to plugins that support the feature. For the developers behind those plugins, Anthropic presents this as a way to get more existing users connected, alongside the separate benefit of acquiring new ones.